Annotating pathology images is one of the purposes of connecting Claude to Concentriq LS, and four tools are named for that work. Going by their names, they cover creating (`create_annotations`), deleting (`delete_annotations`), getting (`get_annotation`) and listing (`list_annotations`). All four belong to the Concentriq LS plugin and appear in the tool list on its page in the Claude marketplace on claude.com.